# Worked Example: Finding the Right Order in a Print Shop's MCP Server

**Problem.** A print shop runs an MCP (Model Context Protocol) server that lets customers assemble photo print orders by asking Claude and then check out themselves. The `start_order` tool begins an order, and `add_photo` adds a photo to an order. One customer can have several unfinished orders. What should `add_photo` use to find the right one?

**First attempt: the most recent order.** A customer starts an order of wedding prints, then an order of holiday prints, then asks to add a photo to the wedding order. The newest order is the holiday one, so the photo lands in the wrong place.

**Second attempt: the order's name.** This fails whenever two orders share a name.

**Solution: a handle.** The MCP specification uses this word for an ID that the server gives Claude when a tool creates a record. Claude returns the ID in later calls, much as a person returns a coat check ticket, and the server finds the record without needing a session. Here `start_order` returns an `order_id`. Each order has its own, it never changes, and Claude knows from the chat which order the customer means.

**Telling Claude how the tools connect.** In a Python server, the triple-quoted text in each `@mcp.tool()` function is the tool's description. The description of `start_order` should say that it returns an `order_id`, and the description of `add_photo` should say that it needs the `order_id` from `start_order`.

**Adding an expiry.** Suppose the shop deletes unfinished orders after 24 hours. That limit belongs in the description of `start_order`, the tool that returns the handle, so Claude can tell customers how long they have to finish.